# Choosing between latency pressure and a latency budget

**Applies to:** the Python recipe "Multi-agent teams under latency pressure and budgets" in the Claude Cookbook (September 18, 2026), which defaults to `claude-fable-5-1` and has not been fully tested on Claude Opus 5 and earlier models.

**The situation.** Your lead agent spawns helper agents that work in parallel, and runs take longer than you want. A team like this optimizes for thoroughness, since nothing in its context mentions the person's waiting time or patience. The recipe shows every agent a shared elapsed-time line and offers two ways to make that time count.

**To make the team work faster, use latency pressure.** Agents see the plain clock, for example `[elapsed 252s]`, and one sentence saying that time matters is placed at the end of the task prompt and at the end of every helper's brief (the instructions a helper receives when spawned). Apart from that sentence, the prompts are the stock ones.

**To have the team pace itself against a number, use a latency budget.** The clock line gains a second figure in seconds: `[elapsed 252s / 600s]`. No explanatory prompt text is added, so `600s` is everything an agent learns about the budget. The code only displays the budget and never enforces it, so it is not a cutoff.

**To measure the effect, run all three arms.**

| Arm | Clock line | Added prompt text |
|---|---|---|
| No clock | none | none |
| Clock with pressure | `[elapsed 252s]` | one time-matters sentence |
| Clock with budget | `[elapsed 252s / 600s]` | none |

The two incentives differ in where they live: pressure is a change to the prompts, while a budget is a change to the clock line.